Once a GitHub-enabled agent has been created in Claude Managed Agents (beta), it still has no repository to work on. The agent, an environment and a repository come together in a session. You pass the agent's ID, the environment's ID and a `github_repository` resource holding the URL, mount directory and GitHub token. In the Python SDK, the method that does this is `client.beta.sessions.create`:

```python
session = client.beta.sessions.create(
    agent=agent.id,
    environment_id=environment.id,
    resources=[{
        "type": "github_repository",
        "url": "https://github.com/org/repo",
        "mount_path": "/workspace/repo",
        "authorization_token": "ghp_your_github_token",
    }],
)
```